**Q: Two Claude Tag questions from our Slack admin: can we manage Claude's memory files ourselves, and why did the footer disappear from an earlier reply in a thread?**

Both trace to the Claude Code 2.1.296 release of October 9, 2026. For memory, Claude Tag added creating, editing and deleting workspace and channel memory files on the Memory tab of the Activity page. This is available to members who hold the Claude Tag Admin permission.

The footer change was intentional. Claude in Slack was changed to show the footer, which carries the session link, model and cost, only on its newest reply in a thread. When a new reply arrives, the one before it drops the footer, so look at the latest reply for those details.